**Q: Named my MCP server "workspace" and Claude Code won't load it. Why?**

That name is taken. Claude Code reserves some MCP server names, such as the names of its built-in servers, and it doesn't load a server of yours that uses one. The message names the affected server:

```text
"workspace" is a reserved MCP server name and was not loaded
```

Rename the server in the place where you define it, for example from `workspace` to `my-workspace`. Other names are reserved as well, so if the same message appears with a different server name, apply the same fix and choose a name that isn't reserved.